**Q: I'm planning to keep the ceiling signing key for openshell-policy entirely off our sandbox host. Is that what's intended, or am I being paranoid?**

That is the intent. Anthropic's openshell-policy quickstart says the policy owner's signing key "belongs on no machine that runs agents." The key signs ceilings, the files (`ceiling.yaml`, one per kind of agent) that state the most network access any session of that kind may ever hold in an NVIDIA OpenShell sandbox. The ceiling is the security boundary, and nothing in the quickstart accepts one that is unsigned or changed since signing. Trust in signers is recorded separately, through the public keys listed in `policy/signers.yaml`.